Step 3 of the clinical-trial-protocol skill (Anthropic's anthropics/healthcare repository) opens with a check. It tells Claude to read `waypoints/02_protocol_metadata.json`, verify that `step_2_status` is "completed", and verify that `waypoints/02_protocol_foundation.md`, the output of Step 2, exists. If Step 2 is not completed, Claude is to show this error and exit:

```
Error: Step 2 must be completed before Step 3.
Step 2 status: [current status]

Please complete Step 2 first to generate protocol foundation (Sections 1-6).
```